# Decision Guide: Zoom Team Chat API or Chatbot API

Zoom Team Chat offers two messaging APIs. With the Team Chat API, messages appear from the authenticated user; with the Chatbot API, they appear from your bot. The partner-built Zoom plugin in the anthropics/knowledge-work-plugins repository includes an API Selection Guide in its team-chat skill, and that guide settles the choice with three questions asked in a fixed order.

1. **Do you need rich interactive messages?** If so, choose the Chatbot API. If not, continue.
2. **Do you need webhooks, for slash commands or button clicks?** If so, choose the Chatbot API. If not, continue.
3. **Should messages appear as the user?** A yes leads to the Team Chat API, and a no leads to the Chatbot API.

Only one path ends at the Team Chat API: no rich interactive messages, no webhooks, and messages that appear as the user.

The choice is not exclusive. According to the guide, one application can use both APIs, and it treats the belief that an app is limited to one of them as a misconception.

## After choosing

The guide gives each API its own three next steps.

| Step | Team Chat API | Chatbot API |
|---|---|---|
| 1 | Environment Setup: get credentials | Environment Setup: get credentials, including the Bot JID |
| 2 | OAuth Setup: implement the OAuth flow | Chatbot Setup: build your first bot |
| 3 | Send Message: send your first message | Webhook Architecture: understand webhook events |

Both paths open with environment setup, but the Bot JID is named only on the Chatbot API path. They diverge at the second step, where the user path turns to OAuth and the bot path turns to building the bot.